**Q: All runs in my Agent Skill eval iteration are graded. How do I roll them up?**

Compute summary statistics per configuration and save them to `benchmark.json` alongside the eval directories, for example `csv-analyzer-workspace/iteration-1/benchmark.json`. Do this once every run in the iteration is graded. Its `run_summary` has `with_skill` and `without_skill` objects, each giving `pass_rate`, `time_seconds` and `tokens` as a mean and standard deviation. A `delta` object holds the differences:

```json
{
  "run_summary": {
    "with_skill": {
      "pass_rate": { "mean": 0.83, "stddev": 0.06 },
      "time_seconds": { "mean": 45.0, "stddev": 12.0 },
      "tokens": { "mean": 3800, "stddev": 400 }
    },
    "without_skill": {
      "pass_rate": { "mean": 0.33, "stddev": 0.10 },
      "time_seconds": { "mean": 32.0, "stddev": 8.0 },
      "tokens": { "mean": 2100, "stddev": 300 }
    },
    "delta": {
      "pass_rate": 0.50,
      "time_seconds": 13.0,
      "tokens": 1700
    }
  }
}
```

The `stddev` values only become meaningful with multiple runs per eval.